**`socratic-drill` and `cold-call-prep`**

`/law-student:socratic-drill [subject]` and `/law-student:cold-call-prep [case]` are two questioning skills in the Law Student Plugin of Anthropic's claude-for-legal repository. The first runs a Socratic drill on a subject: it asks, the student answers, and it pushes back, without giving the answer. The second takes a case, predicts the questions a professor would ask when calling on the student in class, and drills those questions.

```
/law-student:socratic-drill [subject]
/law-student:cold-call-prep [case]
```